During a holiday week at a pet grooming salon, one groomer took a paid day off and then worked long days, while another worked the holiday itself. The owner wonders whether either is due extra pay in the draft payroll.

Two overtime rules in the payroll-prep skill of Anthropic's Small Business plugin apply. PTO (paid time off) usually does not count toward overtime hours, and Claude must state that assumption when it uses it. Holiday premium pay applies only if the owner has a stated policy, and it is never assumed.

For the first groomer, Claude would normally leave the paid day off out of the overtime count and tell the owner so. For the second, no holiday premium appears unless the salon owner has stated a policy for it. The plugin's README says that outputs should be reviewed before use.